**Isn't a strict encoding error the safer failure when writing?**

*Senior backend dev. My instinct is to let invalid Unicode raise during the write in my Python `str_replace` handler for Claude's text editor tool, then report the error. The file stays intact, right?*

It doesn't. An error on invalid Unicode at the write step would leave the file empty, so the strict version can cost you the file's contents rather than just the edit.

The fix is one argument on the `open` call:

```python
with open(file_path, "w", encoding="utf-8", errors="replace") as f:
    f.write(new_content)
```

With `errors="replace"`, the invalid Unicode is written as `?` and the write avoids that error. You may see a question mark in the saved text. Pair this with the usual safeguards for `str_replace_based_edit_tool`: copy the file before the edit and verify the change afterward.